Not every agent needs `send_to_user`, the tool that shows a message verbatim without ending the turn. For a Claude Fable 5 agent that merely narrates routine progress, the model's own summaries are typically adequate. Add the tool whenever the user experience depends on verbatim content or direct user interactions mid-task, and pair it with system prompt wording such as:

```text
Between tool calls, when you have content the user must read verbatim (a partial deliverable, a direct answer to their question), call the send_to_user tool with that content. Use send_to_user only for user-facing content, not for narration or reasoning.
```